**Q: Found what looks like a typo in the Cookbook's Pinecone RAG code: the keyword prompt ends in `Assistant:{{`, and then a stray `"{"` gets glued onto the output. Can I delete both?**

Leave them in, because they work as a pair. The Claude Cookbook recipe "Retrieval-augmented generation using Pinecone" (February 18, 2024, written for the older claude-2.1 model) builds its keyword prompt as a Python f-string, in which `{{` produces one literal brace. The prompt therefore ends with `\n\nAssistant:{`, so claude-2.1 continues a JSON object that has already been opened. That first brace belongs to the prompt, and the code adds it back to the front of the returned text:

```python
keyword_json = "{" + get_completion(create_keyword_prompt(USER_QUESTION))
```

Here `create_keyword_prompt` builds the prompt, and `get_completion` is the recipe's wrapper around `client.completions.create`.